Messages and tool results are not the only things filling a Claude model's context window. The tools configuration is an input on each turn of a tool-using conversation on the Claude API, so the definitions take space away from history and output. A developer who finds that this overhead has grown too large can defer the definitions, and the feature that does so is the tool search tool.